`stop_reason: "tool_use"` is the value on a Claude API response that has been paused by a programmatic tool call, meaning a call made from Python that Claude is running with the code execution tool (`code_execution_20260120` or later). The same response carries a `container` ID and a `tool_use` block for the tool that was called, for example `query_database`. Inside that block, the `caller` field identifies the code execution run behind the call. Return the tool's result so that the code can complete.